**I pasted our help desk articles into the prompt. Do I also tell Claude what to do with them, and if so, how would I word it?**

Add an explicit instruction alongside the articles. Anthropic's IT support example of retrieval grounding (basing Claude's answers on a fixed set of information) places its knowledge base entries in a `<kb>` tag and follows them with this sentence:

```text
When helping users, always check the knowledge base first.
```

That line points Claude to the supplied entries as the material to answer from. The same prompt opens by setting the role: "You're our IT Support AI that draws on knowledge base data." You can adapt both sentences for your own help desk prompt.